Sampling parameters are rejected by Claude Opus 5.6, so remove them from Messages API requests written for Claude Opus 4.6, 4.5, or 4.1. Two more settings go away, each for its own set of starting models. Forced tool use gives way to `auto` for code from Claude Opus 5, 4.8, 4.7, 4.6, 4.5, 4.1, or Claude Sonnet 5. Prefilled assistant turns are removed for code from Claude Opus 4.5 or 4.1.